**The limits of a cache diagnostics comparison**

Cache diagnostics on the Claude Messages API compares a new request against a stored fingerprint of an earlier one, identified by `diagnostics.previous_message_id`. A comparison is not guaranteed, and four limits explain when it is missing.

The first is time. Fingerprints expire after a short period, so the lookup works best between closely spaced requests. An id from too long ago typically yields `previous_message_not_found`.

The second is scope. Both requests must run in the same organization and workspace, and a mismatch also produces `previous_message_not_found`. On the Claude API, the `anthropic-workspace-id` response header reveals the workspace of each response, so the two headers can be compared. On Claude Models on Google Cloud (Anthropic managed), the workspace ID appears in the request URL, and the two URLs are compared instead.

The third is depth, called the comparison horizon. When a conversation is very long and its only change lies deep in the message list, the response might say `unavailable` instead of pinpointing the divergence.

The fourth is the feature's best-effort nature. Diagnostics never blocks a request or causes it to fail. When the information cannot be supplied, the response carries `unavailable`, or `cache_miss_reason: null` if the comparison was still running.

These outcomes share one consequence for interpretation. Normally the diagnostics result is read together with `usage.cache_read_input_tokens` to separate a changed request from a missing cache entry. That reading requires a turn with a real `previous_message_id`, and it does not apply to `previous_message_not_found` or `unavailable`, where no comparison was produced, or to a `null` reason, where the answer is pending and the next turn should be checked.